**Request fragments, emails, and folder paths in Cowork telemetry**

Part of a request can occasionally surface in an OpenTelemetry collector even with content capture off, because an API error message from Claude Cowork may echo some of the request behind it. Users' email addresses and connected folder paths are always present as well. If the echoed text is a concern, the remedy for a Team or Enterprise organization is filtering or redaction at the collector, since these items are sent regardless of the `otlpContentCapture` policy.